**Q: I'm new to writing prompts for coding agents. When the agent in Anthropic's long-horizon coding demo hits a bug, what is it supposed to write down before touching any code?**

Four things. Step 1 of the Debugging Guide in the archived `anthropics/riv2025-long-horizon-coding-agent-demo` repository is titled "Stop and Analyze (Use Think Tool)." It has the agent use the Think tool to state the expected behavior, the actual behavior, a hypothesis listing possible root causes, and a debug strategy made of investigation steps. The guide supplies a template in which the bracketed parts are filled in for the specific issue:

```
[Think]: "I'm encountering [specific issue]. Let me analyze:
- Expected behavior: [what should happen]
- Actual behavior: [what is happening]
- Hypothesis: [possible root causes]
- Debug strategy: [investigation steps]"
```

Root cause analysis follows as Step 2.